Salesforce in Claude is a plugin listed in the Claude marketplace. Its listing describes it as a way to "Sell, market, quote, and serve B2B buyers, all from Claude," where B2B means business-to-business. The plugin is generally available, and the listing names two plans for it: Claude Team and Claude Enterprise.